Hana has written a browser driver and an allowlist function for a small research tool. She now wants Claude to open a page and report its heading, without writing the request-and-reply loop herself.

The tool runner in the Anthropic TypeScript SDK's beta API handles that loop for the browser toolset (`browser_toolset_20260801`). She constructs her driver with its options, passes it in `tools`, iterates over the messages, and closes the browser in `finally`:

```ts
import Anthropic from '@anthropic-ai/sdk';
import { MyBrowser, examplePolicy } from './my-browser';

const browser = new MyBrowser(backend, { urlPolicy: examplePolicy(['example.com', 'iana.org']) });
try {
  const runner = new Anthropic().beta.messages.toolRunner({
    model: 'claude-sonnet-5-6',
    max_tokens: 1024,
    tools: [browser],
    messages: [{ role: 'user', content: 'Open example.com and tell me the page heading.' }],
  });
  for await (const message of runner) console.log(message);
} finally {
  await browser.close();
}
```

`MyBrowser` and `examplePolicy` are Hana's own code, because the SDK ships neither a driver nor a URL policy.